**What exactly lands on Anthropic's plate with Claude Managed Agents?**

*Filling in a "who owns what" spreadsheet before a planning meeting. I need the line items.*

There are three line items, and Anthropic hosts all of them for you under Claude Managed Agents:

1. The runtime, meaning the environment the agent runs in.
2. Tool execution, meaning the running of the tools the agent uses.
3. The agent loop, the repeating cycle that drives the agent's work.

Among the three paths for building with Claude, this one offloads the most implementation to Anthropic. The Claude Agent SDK provides a loop and tool execution, but in a process you operate. The Messages API leaves the loop, the tools and the infrastructure to you.